A developer planning next quarter's work on a grant-writing assistant searches the codebase for model names that might stop working. Two turn up in Claude API calls: `claude-opus-4-5` in the drafting service and `claude-mythos-preview` in an experiment.

Both are deprecated, meaning they are retiring soon. Claude Opus 4.5 has the alias `claude-opus-4-5` and the full ID `claude-opus-4-5-20251101`, so the search should cover both strings. It retires on Jan 22, 2027, and the suggested replacement is `claude-opus-5-6`.

Claude Mythos Preview has no alias, only the ID `claude-mythos-preview`, and its retirement date is still to be announced. Its successor is `claude-mythos-5-2`, which is for verified organizations only.

These statuses hold for the Claude API, Claude Platform on AWS, Claude Models on Google Cloud (Anthropic managed) and Microsoft Foundry. Amazon Bedrock and Google-managed Google Cloud models keep their own schedules.